Which of an organization's Claude Platform workspaces used the most tokens last week, and what did each one cost? Answering takes usage and cost data broken down by workspace, with the default workspace included. That workspace, which every organization has, is identified in such data by its own workspace ID, so filtering or grouping by workspace treats it like the rest. The tool that provides this workspace-level view is the Usage and Cost Analytics API.